`@JsonTypeName` overrides the name of a tool in the Anthropic Java SDK. It is placed on a tool class, meaning a Java class that defines a tool for the Claude API. Without the annotation, the tool is named after the class's simple name converted to snake case, so `GetWeather` becomes `get_weather`. With it, the SDK uses the annotation's value as written.

```java
@JsonTypeName("lookup_weather")
static class GetWeather {
    public String location;
}
```

This tool is named `lookup_weather`.